A game audio designer named Priyanka can hear the sound she needs for a cave level: something low, damp and slowly swelling. She has no idea what a sample library would call it, and she would like to search with those words.

The Splice MCP Server, available from Splice's listing on the Claude marketplace, has a tool for this called Describe a Sound. It searches Splice's catalog of royalty-free samples through natural language, meaning an ordinary description like Priyanka's, so that a music creator can find the right sound. The listing's tool list includes the identifier `describe_a_sound`.

The listing labels the tool "Describe a Sound (Beta)", so Priyanka should know that it is a Beta feature. She can get it by choosing "Add to Claude" on the Splice listing and then describing the cave sound in her own words.